A report that marks a setting as disabled just because no row came back for it misreads the data. Absence signals that the setting is out of the administrators' hands: it is governed by Anthropic policy, or the organization doesn't have it available. Two linked organizations can thus return different sets of rows. This omission rule applies to the `settings` list of the effective organization settings endpoint in the Compliance API.